Claude 2.1 was described by Anthropic, in an article dated December 6, 2023, as its recently launched state-of-the-art model. The model offered a 200K token context window, which Anthropic equated to around 500 pages of information. Anthropic called the window powerful but added a condition: using it effectively required some careful prompting. The description appeared in "Long context prompting for Claude 2.1".